Making the Model Context Protocol (MCP) inspector easier to maintain and more reliable is the purpose of a ground-up redesign under way in the MCP community. The result of that effort is a new, web-based inspector called Inspector V2. The community body responsible for building it has the group type Working Group and is named the Inspector V2 Working Group.